**Glossary: response-side names in a manual Claude tool loop (Go SDK)**

These entries cover the helpers that a hand-written loop on `client.Messages.New` in the Anthropic Go SDK uses once a response, called `resp` here, has arrived.

**`resp.ToParam()`** converts the returned `Message` into the `MessageParam` form that the history slice holds. One call is enough. The loop appends the converted reply first and handles the reply's tool calls afterwards.

**`ContentBlockUnion`** is the type of each element in `resp.Content`. It is a flattened struct, so a block is not yet a concrete variant such as a text block.

**`block.AsAny()`** returns the actual variant. A type assertion on its result picks out text:

```go
for _, block := range resp.Content {
    if text, ok := block.AsAny().(anthropic.TextBlock); ok {
        fmt.Println(text.Text)
    }
}
```

**`anthropic.ToolUseBlock`** is the variant for a tool call. The loop finds it with `switch variant := block.AsAny().(type)` and a `case anthropic.ToolUseBlock:` branch.

**`block.Input`** holds the call's arguments as an unparsed `json.RawMessage`. It is not a decoded value.

**`variant.JSON.Input.Raw()`** gives the raw JSON string of those arguments. Inside the tool branch it feeds `json.Unmarshal`, with a target struct whose tags match the argument names:

```go
var in struct {
    A int `json:"a"`
    B int `json:"b"`
}
if err := json.Unmarshal([]byte(variant.JSON.Input.Raw()), &in); err != nil {
    log.Fatal(err)
}
```

**`anthropic.NewToolResultBlock`** builds the `tool_result` block that answers a call. Its three arguments are the tool use ID, the content and an `isError` boolean, and it returns a `ContentBlockParamUnion` ready for a message. After a successful addition, `result := fmt.Sprintf("%d", in.A+in.B)` produces the content string and `anthropic.NewToolResultBlock(block.ID, result, false)` wraps it. The value `block.ID` is the `tool_use_id`.